**`CLAUDE.md` guides Claude Tag; a required status check enforces**

A `CLAUDE.md`, the file of conventions and setup at a repository's root, is guidance for Claude Tag (Claude in Slack). A required status check is a gate. If a pull request must carry a label or pass a check, make that a repository rule, not a memory note or a skill. Review works the same way: requiring approval from someone other than the person who asked Claude for the change should also be a repository rule.